The head of an architecture practice wants to know whether an AI model could draft project briefs well enough for her staff to use. Generic test scores say nothing about briefs.

Anthropic's article "How to evaluate new models" recommends building an eval, a test of the model, from real-world tasks, and grading it against the standard one's own people are expected to meet. The reason given is that this shows how a model will perform on that particular work. Rogo, which operates an AI platform for financial firms, and the hedge fund Walleye Capital design their evals this way. Both create tasks, reference answers, and rubrics with domain experts who actually do the work. Following that method, she would have her senior architects supply real briefs as tasks, write reference answers, and set grading rubrics at the level expected of staff.